`/capacity-plan` plans resource capacity and is one of the slash commands in Anthropic's Operations plugin, found in the repository anthropics/knowledge-work-plugins. Its work consists of workload analysis, headcount modeling and utilization forecasting.

```
/capacity-plan
```

The user either uploads team data or describes their resources. The command then returns utilization analysis, bottleneck identification and headcount recommendations.